The owner of a small consultancy is reorganizing his outreach after a colleague moved to another role. He wants to hand that colleague's campaigns to someone else and shelve a few finished ones, but he worries that a loosely worded request to an AI assistant could change something important before he notices.

The marketplace listing for Reply.io MCP for Claude, the plugin that connects a Reply.io account to Claude, addresses this concern. It says: "Claude checks with you before high-impact actions like archiving a sequence or changing its owner, so nothing big happens without your OK." Both of his tasks match the listing's examples. According to that statement, when he asks Claude through this plugin to reassign a sequence or archive one, Claude asks for his confirmation before going ahead.